**Polling for events in the MCP Events extension**

The Model Context Protocol (MCP) Events extension lets a client subscribe to things that happen in an upstream system, such as an email arriving. This passage describes poll delivery as accepted in SEP-3415 (Final, created 2026-10-05). The current MCP specification is authoritative for anything changed since.

A subscription is an event type name together with its arguments. An `events/poll` request holds exactly one of them, so a client that watches three subscriptions runs three separate poll loops. The request parameters look like this:

```json
{
  "name": "email.received",
  "arguments": { "from": "*@anthropic.com", "redact_pii": true },
  "cursor": null,
  "maxAgeMs": 300000,
  "maxEvents": 50
}
```

Here `name` is the event type and `arguments` are the subscription arguments. Two parameters are optional: `maxAgeMs` tells the server not to replay events older than that many milliseconds, and `maxEvents` caps how many events come back.

The `cursor` marks the subscription's position. It is opaque, which means that the client does not interpret it: the client saves the value from one response and sends it with the next poll. Sending `null` asks the server to start from now. The server answers such a request with no events and a fresh cursor for the polls that follow.

A response has `resultType: "complete"` and an `events` array. Each entry in the array is an occurrence with an `eventId`, a `name`, a `timestamp` and a `data` payload. The cursor sits at the response level, next to `truncated`, `hasMore` and `nextPollMs`. Most polls return an empty `events` array, which means that nothing happened, and that common case should be cheap.